**The `anthropic-version` header in Anthropic SDKs and the `ant` CLI**

`anthropic-version` is the header that sets the Claude API version of a request. Earlier SDK and CLI versions sent `2023-06-01` with every request. The new major versions, such as Python 2.0.0, TypeScript 1.0.0 and `ant` CLI 2.0.0, send `2026-10-21`, including from their Amazon Bedrock and Google Cloud clients. Removed parameters and old field names are gone from the SDK types and from the CLI's flags and output. On Amazon Bedrock, `2026-10-21` is available only for Claude 4.7 and later models.